If the content of a lesson changes after its documents have been produced, Claude working under Anthropic's `k12-lesson-plan-creation` skill does not start by editing a document. The change is entered first in the file that all the documents are built from. The skill likewise forbids Claude to reproduce lesson content in a document by re-typing it from memory. The file at the center of both rules is `lesson.json`, the lesson's common baseline.